Companies outside retail, travel, telecom, and entertainment are not excluded from Anthropic's commerce agent pattern, which Anthropic says isn't limited to any of those four industries. The four names identify the reference implementations that come included, and each is meant as a place to start from. They ship with the Claude commerce agent repository, the open blueprint for building commerce agents on Claude.